`set ANTHROPIC_ENVIRONMENT_KEY` is what `start.sh`, the script that starts the sandbox side of the self-hosted sandbox demos in anthropics/claude-quickstarts, says when it finds no environment key. The key is neither present in `.env` as an uncommented line nor exported in the shell that runs the script. It signals that the setup step of minting the key in the Console and adding it to `.env` was not done.